A team lead has clicked through the individual results of a code-review skill and likes them. Before going further, he wants numbers on how often the checks passed, how long runs took and how many tokens they used, with the skill and without it.

Those figures are in the "Benchmark" tab of the eval viewer that belongs to Anthropic's skill-creator skill, in the claude-plugins-official repository. The tab is a stats summary showing pass rates, timing and token usage for each configuration, such as the with-skill run and its baseline. It includes per-eval breakdowns, so he can see each test case separately, and analyst observations about patterns that aggregate stats might hide.

The viewer's other tab, "Outputs", is where he read individual test cases and can leave feedback.